**A channel owner rewrote Claude's instructions by hand yesterday. Tonight my sync script sends instructions for that same channel. Will Claude Tag protect the human's edit?**

It won't. Your script's change comes later, so it wins. In Claude Tag (Claude as a Slack teammate), the rule is symmetric: a Claude Tag API write overrides an earlier edit from claude.ai or Slack, and a later manual edit overrides the API's value.

With the Python SDK, this beta call on a channel that is already set up replaces the settings you send and keeps the others:

```python
client = anthropic.Anthropic()

channel = client.beta.organization.claude_tag.slack_channels.create(
    slack={"workspace_id": "T01ABCD2EFG", "channel_id": "C05HJKL6MNP"},
    settings={"instructions": "Answer in the language of the question."},
)
```

Yesterday's instructions would be replaced, so copy anything worth keeping into your script first. The API is limited to Claude Enterprise organizations.